# Incident review: three Compliance API jobs and one shared limit

**Summary.** A Claude Enterprise customer ran three nightly jobs against Anthropic's Compliance API and received `429 Too Many Requests` responses once their schedules overlapped.

**The jobs.** One polled the Activity Feed. A second pulled transcripts from the local session endpoints, which cover sessions on users' machines captured while users are signed in with their Claude Enterprise account. It collected Claude Code, Claude Science, Claude for Microsoft 365, Claude in Chrome, and the Claude add-ins for Google Docs, Google Sheets, and Google Slides. The third called the remote session endpoints, which cover sessions that run in the cloud in Anthropic-managed environments, including Claude Tag sessions, which can also run on a self-hosted runner pool.

**Cause.** Each author capped their own job at 250 requests per minute and treated the limit as a per-endpoint allowance. In fact all `/v1/compliance/*` endpoints draw on one limit of 600 requests per minute for each parent organization. Three jobs at 250 came to 750. (For a standalone Claude Console organization, one with no parent, the 600 applies to that organization.)

**A second gap found in review.** The remote job assumed the shared limit was its only constraint. Remote session endpoints have an additional request budget on top of the 600. Local session endpoints do not, and count against the shared limit alone.

**Actions.**

1. Route all three jobs through one throttle that holds their combined rate within 600 per minute.
2. Treat the remote job as bound by both budgets.
3. Leave the local job governed by the shared throttle only.